**Q: From Cursor's point of view, the biggest gain across the Sonnet releases was cleaner code, right? That's what I'd care about most as a reviewer.**

Clean code was on co-founder Michael Truell's list, but he ranked something else first. Speaking with Anthropic, he called Claude Sonnet 3.5, then 3.7, then Sonnet 4 big step-ups for Cursor, the AI coding platform. He said those models improved in intelligence, in the UX (user experience) of the model, in personality, and in the ability to write clean code. The improvement he singled out as most important was "the ability to take action and take on whole tasks instead of just answering queries."